Every call in a museum audio-guide app passes through one logging wrapper around `client.beta.messages.create` in the Python SDK. The developer wants to stop uploading the visitor's entire conversation on each question, but doesn't want to replace the wrapper with a different helper object.

Message threads, a beta feature of the Claude API's Messages API, work without the SDK's thread helper. A thread holds the conversation on the server for a short time, so later turns carry only new messages. The developer adds a `thread` field to each ordinary request: `{"type": "create"}` on the first, then `{"type": "continue", "previous_message_id": "<previous id>"}` afterward. The same field works from cURL or the CLI.

The `message-threads-2026-08-12` beta header belongs on every request of the thread, not only the first. In Python, the wrapper can pass `betas=["message-threads-2026-08-12"]` on each call.